Lena's quarterly report lists when each consultant at her firm earned a badge for a Claude Academy course. Her date parser handles some records and crashes on others.

The records come from the Claude API's List Academy Enrollments endpoint, `GET /v1/organizations/academy/enrollments`. In each Academy Enrollment, `created_at`, `updated_at` and `badge_issued_at` are RFC 3339 timestamps, a date-time format that looks like `2026-12-08T18:04:10Z`. The `badge_issued_at` field can also be null, and it stays null while the member has no badge for the course. Lena's parser should test for null first and parse the value only when a timestamp is present. For enrollment dates she can use `created_at`, which records when the member first enrolled.

The endpoint takes an Admin API key with the `read:academy` scope and serves Claude Enterprise organizations only, excluding Claude Platform (Claude Console) organizations and organizations with HIPAA readiness enabled.